# The EFS eligibility list, from download to mark

Anthropic's eligibility list is what a platform matches its customers against when it onboards them to Enterprise Frontier Safeguards (EFS) on Claude Platform. Following one version of the list through its use shows the rules attached to it.

Access comes first. A platform can obtain the list after it is approved and has accepted the EFS terms. Each version is downloaded once, through the same requests as for zero data retention (ZDR), and the platform keeps the version's ID.

Possession carries limits. Under the platform's Agreement with Anthropic the list is confidential: checking eligibility is its sole use, and only those within the organization who need it for that work may see it.

The list is also not the first filter. Eligibility is possible only for a customer with a direct agreement with the platform, and anyone else counts as a customer without EFS. Where Anthropic has approved the platform's criteria in writing, those criteria are applied before the list.

The version matters again when the customer's user profile is marked. In the Claude Console, an Organization Admin either follows **Add user profile** on the User profiles page or opens an existing profile and turns on **EFS eligible**. The **Eligibility list version** control preselects the newest version. Suppose a customer was matched on Monday and a newer list appeared before the mark on Thursday: the admin must pick the older version that was actually used.

The mark itself is a statement to Anthropic. It says that the platform established the customer's eligibility as the EFS terms require and that it holds the required records, which Anthropic might audit.